**Our plugins live on GitHub Enterprise Server. Since it's still GitHub, `/plugin marketplace add team/plugins` should work, right?**

No. In Claude Code, the `owner/repo` shorthand always means github.com, so `team/plugins` would not refer to your Enterprise Server instance. GitHub Enterprise Server is treated like GitLab, Bitbucket or any other git host: users pass the full repository URL to the add command in a Claude Code session.

```
/plugin marketplace add https://gitlab.example.com/team/plugins.git
```

Replace that example address with the URL of your own marketplace repository and send the complete command to your users. They need `git` installed, and they need access to the host from their own machine.